A session can sit in the queue of a self-hosted Claude Managed Agents (beta) environment without ever turning into a failure; that happens whenever no worker claims work. To see why, find out how many workers polled in the last 30 seconds and how many items are waiting to be claimed. The work queue stats report these as `workers_polling` and `depth`, spelled `WorkersPolling` and `Depth` in C# and Go.